A travel-planning startup began with nothing more than a model name in its assistant's configuration. Now the developer wants to attach an effort level to that choice and is looking for a place to put it. In Claude Managed Agents (beta, header `managed-agents-2026-04-01`), the required `model` field of the CreateAgent request body accepts two forms.

The short form is a bare string:

```json
{ "name": "Trip planner", "model": "claude-opus-5-6" }
```

The long form is an object with the shape `{id, speed?, effort?, inference_geo?}`, where a question mark marks an optional key. The model ID moves into `id`, and `speed`, `effort` and `inference_geo` go beside it inside the same object. The developer switches from the string to the object and sets `effort` there. When none of the three optional settings is needed, the bare string is enough. Either way, `model` cannot be left out.